Oleg wrote a guard script that Claude Code runs before its tool calls. The script spots a forbidden action, prints a complaint, and exits with code 1. Oleg sees the error on screen, yet the action goes through anyway.

The cause is the exit code. His script is a `PreToolUse` hook, a command that Claude Code runs before a tool call, and its exit code decides the behavior. Exit code 0 means proceed normally. Exit code 2 blocks the action, and the stderr message is fed back to Claude so that it knows why it was blocked and can adjust. Any other exit code, including 1, is a non-blocking error that is shown to the user but does not stop anything.

Oleg's fix is to have the script write its reason to stderr and exit with code 2 when it finds a forbidden action.